# Decision Guide: Whom to Involve in a Life Sciences AI Program

Anthropic's Enterprise AI Transformation Guide for Life Sciences describes the stakeholders whose support an AI program needs. Its list is not exhaustive, and it is arranged here by need.

- **If the need is resources or strategic priority,** turn to executive leadership: the CEO, CFO and COO.
- **For an understanding of research realities,** involve scientific leadership such as the CSO, VP of R&D and Head of Computational Biology.
- **When the path to submission is at stake,** its owners are clinical and regulatory leaders: the VP of Clinical Operations, Head of Regulatory Affairs and Head of Clinical Data Management.
- **Where infrastructure and security matter,** the CIO and CISO manage them.
- **To ensure GxP (Good Practice) and regulatory adherence,** bring in compliance and quality teams.
- **On whether the tools will succeed or fail,** the final decision rests with bench scientists, bioinformaticians and regulatory specialists.

**If decisions must be made across functions,** the guide recommends an AI steering committee with real decision-making authority. It seats a C-suite sponsor who can clear organizational obstacles, functional leaders who know operations, technology executives who grasp implementation requirements, finance representatives who track ROI and budgets, and legal or compliance leaders who can set governance.

**If the question is where to begin,** the advice is to listen rather than evangelize. Leaders ask where scientists lose time to manual assembly work, which workflows feel broken, and what keeps regulatory teams compiling submissions late at night. The guide says this starting point builds trust, keeps strategy tied to real needs, and turns skeptics into advocates.